**Worked example: a session with Hostinger Connector**

Suppose a developer has a Next.js app open in Claude Code and has added Hostinger Connector, the Claude marketplace plugin for deploying, managing and monitoring Hostinger services. The plugin's purpose is to let that developer ship sites and apps, handle domains and DNS, run WordPress and operate VPS servers while staying in the coding environment. It has no command set to learn. The listing says that the user describes the task and Claude chooses the appropriate tool or deployment skill. Each prompt below is one that the listing suggests.

The developer begins with the app:

```
deploy this Next.js app to example.com
```

Checking build logs is among the things that Claude can do through the plugin, so the developer could ask about them in the same session.

Next comes DNS:

```
create an A record pointing example.com to 1.2.3.4
```

Editing DNS records and snapshots is one of the plugin's features beyond deployment, as are searching for and registering domains.

The developer then turns to a Hostinger VPS:

```
show VPS metrics for the last 24 hours
```

Monitoring is one of three VPS controls that the plugin gives Claude; the other two are firewalls and snapshots.

For a simpler project, the listing offers "deploy my static site to Hostinger". Other requests in the same style could concern mailboxes, online stores, email marketing contacts, subscriptions or orders, all of which Claude can manage through Hostinger Connector.